While reviewing a teammate's pull request for a Windows meeting bot, Adaeze wonders what the audio calls return and what happens when the second argument to the mute call is left off.

The Zoom plugin's architecture guide for the Zoom Windows Meeting SDK shows these pure virtual methods on `IMeetingAudioController`, the interface that controls meeting audio:

```cpp
virtual SDKError SetEvent(IMeetingAudioCtrlEvent* pEvent) = 0;
virtual SDKError JoinVoip() = 0;
virtual SDKError MuteAudio(unsigned int userid, bool allowUnmuteBySelf = true) = 0;
virtual SDKError UnMuteAudio(unsigned int userid) = 0;
```

All four return an `SDKError`. `SetEvent` registers a listener, `JoinVoip()` connects to VoIP audio, and the mute and unmute methods take a user ID. Because `allowUnmuteBySelf` defaults to `true`, omitting it permits self-unmute. The guide notes that the controller has more control methods beyond these four.